Covering both `www.example.com` and `example.com` in a Claude Managed Agents web filter takes one entry: the bare domain. A listed name includes everything beneath it, and `www.` is simply one more subdomain, so an entry of `www.example.com` would miss the bare host. For a narrower scope, name the subdomain itself. The `web_search` entry below admits `docs.example.com` while leaving out `api.example.com` and `example.com`. The same matching applies to `blocked_domains` and to `web_fetch`.

```json
{
  "type": "web_search",
  "name": "web_search",
  "enabled": true,
  "allowed_domains": ["docs.example.com"]
}
```